**Q: When I list agents with `anthropic_beta_bedrock_agents` and one shows `version` 3, that's the version it's on now, correct?**

Yes. In the list of agents, the `version` attribute of each item is the agent's current version. The `anthropic_beta_bedrock_agents` data source, part of the public-beta Anthropic Terraform provider, defines `version` as a number giving the version of the agent that the item shows.

Numbering starts at 1 and increments when an update changes the agent, so an agent at version 3 has had two such changes since it was created. The attribute reads differently in the list of an agent's versions: there, each item shows a different version of the same agent, rather than only the current one.